A mobile developer asks Claude, in a Claude Code terminal session, to kick off a full release build through his team's build server and then fix a typo in the changelog. He expects the typo to wait until the build is over, yet Claude edits the file almost at once, and the footer reads `1 MCP task`.

The build call became an MCP task: a long job that a Model Context Protocol (MCP) server runs itself, available in Claude Code v2.1.304 or later. In the main conversation, such a tool call returns as soon as the server accepts the job, which frees Claude to carry on. The exception is when the user has made Claude wait for the result.

While the build runs, the footer displays the task count, and Claude Code tracks the job by checking its status.